**Q: Can I count on at-least-once delivery from the MCP Events extension, even if the server restarts?**

Only under two conditions. The MCP Events extension (SEP-3415, created 2026-10-05) provides at-least-once delivery in all three modes (poll, push and webhook) when the cursor is backed by a durable upstream, and when the client replays from its last known cursor on reconnect or restart. The cursor is the opaque string that marks a position in the event stream.

Emit-only event types are weaker. They are at-most-once across server restarts, because the in-memory buffer and its cursors do not survive.

Exactly-once delivery is not a protocol guarantee. It requires application-level deduplication by `eventId`, the identifier carried on each event.